Imagine submitting your Claude plugin for your organization's library, then spotting a mistake and fixing it while the request waits. The fix isn't part of what gets reviewed, since the request holds the plugin as it was at submission. This freezing of the submitted version applies on Team and Enterprise plans when an Owner has set **Publishing** to **Requires review**.